**Q: I'm new to Microsoft 365 Copilot and keep seeing something called "Researcher" mentioned. What is it, and does it only search the internet?**

Researcher is Microsoft's reasoning agent in Microsoft 365 Copilot, meant for complex research that takes multiple steps. It is not limited to the internet. According to Anthropic's September 24, 2025 announcement about Claude in Microsoft 365 Copilot, Researcher reasons over the web and trusted third-party data, and also over your own work content, including emails, chats, meetings and files. That same announcement added model choice: users who opted in could have Researcher powered by Claude Opus 4.1.